**Which SDK language a hook requires**

A developer who writes an agent in Python with the Claude Agent SDK can attach callbacks, called hooks, to only part of the agent's lifecycle. Python covers tool calls (`PreToolUse`, `PostToolUse`, `PostToolUseFailure`), prompt submission (`UserPromptSubmit`), stopping (`Stop`), subagents (`SubagentStart`, `SubagentStop`), compaction requests (`PreCompact`), permission decisions (`PermissionRequest`) and status messages (`Notification`). TypeScript offers those same ten plus all the remaining events. An SDK callback for session initialization or termination, for instance, uses `SessionStart` or `SessionEnd`, which only the TypeScript SDK has.